Helping to create guidance on AI and keeping the campus community informed is the charge given to a group of psychologists, education researchers and technologists at Syracuse University, according to Chief Digital Officer Jeff Rubin. They take part in forums open to all faculty and staff, where worries about AI can be raised, whether the topic is cheating, mental health, sustainability or something else. Syracuse, which rolled out Claude across the university, calls these forums Communities of Practice.